The JSON that travels between a Model Context Protocol (MCP) client and server looks the same whether the specification describes a request's parameters inline or through a named schema. Keeping this on-the-wire format unchanged was intentional when MCP payload definitions were split from their JSON-RPC method definitions, because it made the split fully backward-compatible. The proposal that made the split without altering any protocol message format is SEP-1319, created on 2025-08-08. It records the design as accepted, and protocol changes made after its finalization are not part of it.